Months of small gem updates have kept a craft brewery's tasting-note writer current, and its developer assumes the Ruby app now talks to the latest edition of the Claude API. That assumption is wrong.

Every request to the Claude API uses an API version. In the Anthropic Ruby SDK (the `anthropic` gem), that version is tied to the gem's major version, the first number in a release such as 2.0.0. Requests use whichever API version was current when that major version was released, so updates within the same major version leave the API version where it was.

To reach a newer API version, the brewery upgrades the gem to a new major version. Version 2.0.0, for example, is the first to use `2026-10-21`, and Anthropic's guide "Migrating to API version 2026-10-21" explains how to upgrade.